An agent that updates outdated website themes for a hosting company runs on Claude Sonnet 5.5. The finance lead refuses a trial of Claude Opus 5.5, reasoning that doubled prices mean a doubled bill.

The first half is right: each of Opus 5.5's token prices, cache reads included, is twice Sonnet 5.5's. The conclusion doesn't follow, because a more capable model can finish a task with less work. On Anthropic's SWE-bench Pro subset, Opus 5.5 at `low` effort (effort is the per-request setting that trades cost for intelligence) cost only about 7% more per solved task than Sonnet 5.5 at its default. The two solved about the same share of tasks, inside run-to-run noise. The company should include Opus 5.5 at `low` among its candidates and price each one per completed theme update on its own traffic.